**Q: Why doesn't the pre-meeting workflow just copy last quarter's saved portfolio and update it? That seems quicker than starting over.**

The `/pre-meeting` skill in Anthropic's Claude for Financial Advisors plugin tells Claude to build fresh because cloning takes more calls. A clone in the portfolio analytics platform (for example BlackRock Advisor Center) does carry account structure forward, but the next step re-keys today's holdings and re-resolves every position anyway. Cloning would cost a clone, a rename and an update, where a create costs one call. The clone tools also generate their own names, so applying the skill's dated name, `"{Household Name} — Pre-Meeting {YYYY-MM-DD}"`, would be a second write regardless.